**Q: I assume the claude-for-legal law-student plugin needs to know which law school I attend so it can pitch questions at the right level?**

No, the name of the school isn't needed. The `/law-student:cold-start-interview` skill in Anthropic's law-student plugin asks for a school type instead, chosen from T1, T2, T3 or T4. That category is what calibrates difficulty in the downstream drill skills and in exam forecasting (`/law-student:exam-forecast`). The question comes up in Part 1 of the interview, "Where you are," alongside your year, your classes this semester, and your bar jurisdiction and target date if you know them.